**Briefing: what is free in Idiolect, what is Pro, and which tools it has**

*Subject.* Idiolect is a plugin in the Claude marketplace that aims to have Claude write in the user's real writing voice instead of a generic AI one.

*Free features.* Three things cost nothing, according to the Idiolect listing: capturing your voice, getting your voice card, and scoring text. Capturing a voice is the step in which the plugin learns how a person writes from that person's own writing.

*Pro tier.* Full ghostwriting is the feature that the Pro tier unlocks. A person can therefore capture a voice and score text without paying, while full ghostwriting sits on the paid side of the line.

*Tools.* The plugin provides four tools, with these exact names:

```
get_my_voice
score_voice
rewrite_in_voice
draft_in_voice
```

Every name ends in `voice`. Two of them, `rewrite_in_voice` and `draft_in_voice`, name the two kinds of writing that the connector returns, which are rewrites and drafts. The other two are `get_my_voice` and `score_voice`.

*Privacy.* On the handling of the material that users hand over, the listing makes a one-sentence statement: "Your writing samples stay private." That assurance is the Idiolect listing's own claim.